**What the Claude Code worktree sweep counts as work**

The periodic worktree sweep in Claude Code removes old git worktrees that Claude created for subagents and background sessions, but it leaves in place any worktree that still holds work. Work means changed files, untracked files or unpushed commits. Gitignored files are not counted, so their presence doesn't stop a removal. Copy out any gitignored files you need before the sweep reaches the worktree.